**No build tooling on the laptop**

Tomás is a Python data engineer. He would like to add a small custom behavior to Claude Code, but his laptop has no JavaScript toolchain, and he has put the idea off because he expects to install a runtime and configure a compiler first.

He can skip that setup. The feature he wants is a Claude Code mod: a plugin with an entry file, called the hooks module, whose functions Claude Code calls when events happen. Claude Code loads `.js` and `.ts` files directly, so writing a mod by hand requires no Node.js, no bundler and no build step. Tomás can save his code as `hooks/register.js` in the mod's directory, and Claude Code loads that file as written. A TypeScript file needs no compile step from him either. Mods require Claude Code v2.1.287 or later.